**Test plan: four fixtures for a hand-written Claude stream consumer**

This plan covers code that reads server-sent events from the Claude Messages API directly, without an SDK accumulation helper. Each fixture is a recorded or synthetic event sequence.

*Fixture 1, the normal sequence.* Feed in `message_start`, whose `Message` object has empty `content`. Follow it with two content blocks, each made of `content_block_start`, several `content_block_delta` events and `content_block_stop`. Finish with one `message_delta`, which carries top-level changes to the final `Message`, and then `message_stop`. Assert that two blocks come out and that the consumer finishes at `message_stop`.

*Fixture 2, a block without deltas.* Send `content_block_start` directly followed by `content_block_stop`. Three kinds of block arrive whole in this way: server tool results such as `web_search_tool_result`, the `fallback` block at each model boundary of a server-side fallback, and `redacted_thinking` blocks, unless the request asks for token estimates. Assert that the block is kept and that the consumer doesn't wait for a delta.

*Fixture 3, two `message_delta` events.* A stream may contain more than one. Give the first a `usage` token count of 40 and the second a count of 95. The expected result is 95. A result of 135 shows that the consumer adds the values, which is wrong because the counts in `usage` are cumulative.

*Fixture 4, an incomplete block.* This case applies only when the request enables Resumable Messages, which are in beta. End a tool use block with a `content_block_stop` event that has `incomplete: true`. Assert that the block is absent from the final `content` and that its tool input is never parsed. Repeat with a thinking block, and assert that the consumer doesn't wait for the thinking signature.